Rows with a `null` `tags.claude_apps` value can include usage and cost from chats and sessions that do have a tag. This field carries chat and session tags in the Usage and Cost Analytics API on Claude Platform (beta, header `analytics-usage-cost-2026-08-24`). One reason is that the app didn't send the tag with some of the usage. Another is claude.ai Research: part of each run's cost has no value, even if the chat is tagged. These rows are expected.